"How do I give my team their plugins back?" asks the Owner of a consulting firm's Claude Enterprise organization. His consultants have lost synced plugins in Cowork and in the Code tab in Claude Desktop, and he wants them working again.

The block has applied since November 30, 2026 to Enterprise organizations that have the "Plugins and skills" switch off, a switch that used to be named "Skills". Anthropic's Claude changelog entry of December 7, 2026 gives the remedy, and it involves two settings. Owners get plugins back in Claude Desktop by turning on "Plugins and skills" along with "Cloud code execution and file creation". As an Owner, he turns on both of them to restore plugins for his consultants in Claude Desktop.